Open the Foundry portal and look for the deployment your application is trying to reach: is it there, and is its configuration right? Then compare its name with what the code passes as `model`, or `Model` if the code is C# or Go, because Claude in Microsoft Foundry expects the deployment name in that field. Those checks are the troubleshooting steps for the `Invalid model parameter` error.